Devon, a backend developer, signs in to Claude Code through his company's Claude apps gateway. He heard that a newer Fable model had become the default, yet when he uses the short name for it, his session still runs the older one.

This was deliberate. Claude Code 2.1.257 added Claude Fable 5.1 (`claude-fable-5-1`) as the default Fable model, but it changed two aliases, the short names `fable` and `best`, to keep resolving to Fable 5 for the time being in Claude apps gateway sessions. The reason is that gateways not yet configured for Fable 5.1 reject it. To use the newer model, Devon opens the model picker and chooses Fable 5.1 there:

```
/model
```

If his gateway has not yet been configured for Fable 5.1, it will reject that choice.